Check two things before pointing a self-hosted Claude Managed Agents agent at a Model Context Protocol (MCP) server by private IP address. The MCP server's certificate must contain that address. You must also trust every other MCP server you have allowed, as they can send requests to the address through redirects. With both satisfied, use the address in the agent's MCP server URL, after adding it to `mcp.allowed_hostnames` and applying that change.